**An invoice scan whose boxes drift toward the top-left corner**

An A4 invoice scanned at 130 DPI (1075×1520 px) goes to a standard-resolution-tier Claude model, and the returned boxes, drawn on the original file, land too high and too far left. Neither side reaches the 1,568 px edge limit, so the developer expected no resize. Claude nevertheless worked on a 924×1307 version, because the scan covers 39 × 55 patches of 28×28 pixels, or 2,145 tokens, against a budget of 1,568. The rule responsible is the visual token limit, and overlooking it explains misaligned coordinates more often than anything else.